**Worked example: matching a delivery team to Claude certifications**

Suppose a consultancy is assembling a team to deploy Claude for a large enterprise client. It has a project lead, two engineers and two solution architects, and it wants each person to hold the Claude Certification Program credential that fits their work.

**The project lead** uses Claude day to day but does not build software. Claude Certified Associate: Foundations fits, since it validates practical, everyday use of Claude for anyone on a Claude-related project. Its range includes consultants, project leads, and both business and technical experts.

**The two engineers** will write the application. Claude Certified Developer: Foundations is the credential for engineers building applications with Claude, and it includes training on the Claude API, tool use and agent development.

**The first architect** designs the agent system. Claude Certified Architect: Foundations is meant for solution architects who design and build agent systems with Claude.

**The second architect** is responsible for how the system integrates across the enterprise and how it is governed and evaluated. That points to Claude Certified Architect: Professional, the advanced credential, which covers integration architecture, governance and evaluation and is built for the scale of large enterprises.

What does the client learn from this roster? Because each credential maps to a specific role, the buyer knows what each certified person was tested on. Anthropic says a certification represents validated capability rather than course attendance: every exam is proctored (supervised) and identity-verified, and each was designed by subject matter experts, including Anthropic's Applied AI team, to reflect real work done in the field.